Cowork's workspace on Windows changed how it uses memory in Claude Desktop v18.19841.1 (2026-12-01) for third-party (3P) deployments. It began to take memory as it needs it, which lets it start on computers that are low on memory. The trade-off appears if memory runs out later: a command can fail after a long wait, or the workspace can stop, usually with no message about memory.